**Worked example: a person's plugin rewrites `PATH` under sec-default**

Consider a terminal session of Claude Code with sec-default seated; this is the built-in mod that guards an organization's policy from user-tier plugins, the ones a person installs. Managed `env` does not set `PATH`, and a person's plugin changes it with `$.env.set`, the call that writes the session's environment.

**The write succeeds.** A variable that managed `env` leaves unset and that is not among the mod's pinned names is the person's plugin's to write.

**Ordinary children see the new value.** Bash, an MCP server, `$.process.run` and the person's own hook, when started afterwards, begin from the environment as written.

**A hook in managed settings sees the old value.** An organization's hook command starts from the environment, and is wrapped in the `CLAUDE_CODE_SHELL_PREFIX`, as they were before any such write in this process. A variable the plugin set or deleted reads as it did earlier, and it is absent if it was absent.

**An organization's own plugin reads the new value.** Its `$.env.get` is answered with the environment as written. Its reads, writes and log lines (the `env.get`, `env.set` and `ui.log` rows) continue past the user tier's hooks.

**That plugin then writes `PATH` itself.** Its value reaches the managed hook even though a person's plugin wrote the variable first. The condition is that no person's plugin stands behind the write. Had it been made while serving a person's plugin, or in a call that a person's plugin raised, it would count as a person's write. The same holds if a hook had changed the value before the write was made. A plugin built into the CLI is counted as a person's for this purpose, apart from sec-default in its seat.